**`/btw` from a subagent's transcript in Claude Code**

`/btw`, Claude Code's side question command, changes what it reads when a subagent's transcript is open. In Claude Code v2.1.314 or later, Claude answers from that transcript instead of the main conversation, so you can ask what the subagent did. A later `/btw` from the same transcript sees only the side questions you asked from it. An agent team teammate's transcript is an exception: from there, Claude answers from the main conversation.